**The Certified queries setting in Claude Data (beta)**

Certified queries is a Claude Data beta setting on Team and Enterprise plans that controls whether users can certify queries so Claude reuses them across the organization. It sits under Data in Templates at Organization settings > Artifacts. When turning it on, the admin picks the marketplace and plugin that store the certified queries. Clearing that choice makes existing certifications go away, and selecting the same plugin again brings them back.